How many webhook events does Claude Managed Agents emit when a memory store holding hundreds of memories is deleted? One, for the store. The memories and their versions are removed in the cascade without events of their own, which fits the general rule that individual memories and memory versions emit no webhooks at all. Code that holds records for those memories should clear them on the store-level notification, whose `data.type` is `memory_store.deleted`.